**Who decides: the lawyer, not the plugin**

Reviewing, verifying and deciding stay with a lawyer, while reading the documents, applying the playbook, spotting issues and drafting the memo are the software's job. That split comes from the README of Anthropic's Commercial Counsel plugin (`commercial-legal`) in the claude-for-legal GitHub repository. According to it, nothing the plugin produces is a legal conclusion; each output is a cited, flagged and gated draft meant for attorney review.